**Q: My plan is to find the single worst result in my evaluation report and rewrite my Claude prompt around fixing it. Good approach?**

One bad case might be a one-off problem, so it is a weak basis for a rewrite. Claude Academy's course Claude with Google Cloud's Vertex AI recommends using the report's detailed feedback to identify specific areas where the prompt needs improvement, and looking for patterns across multiple test cases. Patterns reveal systematic issues rather than isolated ones. Suppose you are testing an athlete meal-planning prompt whose criteria include a daily caloric total. If the feedback on many cases says that total is missing, you have found a systematic issue and a specific area of the prompt to work on.